# Code review: sandbox keys committed to a project's Claude Code settings

A pull request adds this to the repository's `.claude/settings.json`:

```json
{
  "sandbox": {
    "enabled": true,
    "allowNestedUserNamespaces": true,
    "allowNewRepositories": true,
    "ripgrep": {
      "command": "/usr/local/bin/rg"
    }
  }
}
```

**On `allowNestedUserNamespaces`:** The pairing with `"enabled": true` is the right shape for letting sandboxed commands create user namespaces on Linux and WSL2 (v2.1.305 or later), but this is the wrong file. Claude Code disregards a `true` here and in `.claude/settings.local.json`. It accepts one from `~/.claude/settings.json`, `--settings` JSON or managed settings, and from none of them while `CLAUDE_CODE_SUBPROCESS_ENV_SCRUB` is `1`. Only a `false` counts from every file, by settings precedence. Whoever enables it should know that code from a sandboxed command can then end up running outside the sandbox.

**On `allowNewRepositories`:** This targets the `Operation not permitted` error that a sandboxed `git clone` into a new working-directory folder can hit on macOS while the key is `false`. Its scope is user or managed settings, so move it. It needs v2.1.346 or later and weakens the sandbox.

**On `ripgrep`:** The object is well formed, with `command` as the path to a custom `rg` build and an optional `args` array of arguments to prepend. It is also a user or managed key.

**On the planned follow-up:** Adding `sandbox.credentials`, which protects credential files and variables from sandboxed commands, is fine in a project file. Leave out `mask` entries, `allowPlaintextInject`, `awsPairs` and `sigv4`, which are honored only from user settings, managed settings and `--settings`. The `preset` key follows its own scope.